`files` versus `generated_files` is a distinction of origin on a Claude Compliance API chat message from a Claude Enterprise organization. `files` holds what the user attached, as claude.ai stored it: PDFs, images, spreadsheets, documents and pasted text, for example. `generated_files` holds what the assistant created through tool use during the conversation, such as PDFs, spreadsheets or slide decks. One exception applies: on an assistant message, `files` can also include files Claude gave the user from a session in the cloud.